**Q: My `btgt_` ID is real, I copied it from an earlier response, yet Claude Tag's Get Bundle Target gives me a 404. Why?**

A genuine identifier can still produce a 404 on this beta Claude API endpoint, in two cases. First, `target_id` may identify a Bundle Target that belongs to another Bundle, not the one named by `bundle_id` in `/v1/organizations/claude_tag/bundles/{bundle_id}/targets/{target_id}`. Second, the Bundle Target, which is the attachment of a Bundle to a Slack channel or workspace, may have been detached since you recorded the ID. Confirm that the `capp_` and `btgt_` values go together, then check whether the attachment still exists.